**I assumed the Claude model or SDK I use dictates whether tickets get pushed to me or I go fetch them. Where should I be looking?**

Look at your support ticketing system. The choice between a push-based and a pull-based integration for Claude ticket routing depends on what APIs that system provides. Push-based means the ticketing system triggers your code by sending a webhook event to your routing service. Pull-based means your code pulls the latest tickets from the ticketing system on a schedule and routes them then. Start by reviewing what your helpdesk's APIs offer, then weigh the trade-offs: push is more web-scalable but needs a public endpoint, and pull is easier to implement but can be wasteful or slow at the wrong frequency.